**Q: What gets logged each time Claude revises a quote with the Claude for Manufacturing plugin?**

A: The plugin's `quote-build` skill keeps a change record, a log preserved as the quote is revised in place. It holds five things per revision:

1. The revision number and date, which run sequentially on one quote and do not create a new reference.
2. What the customer asked for, written in the customer's own words.
3. What changed in the quote, shown line by line from old value to new value.
4. Why it changed, meaning the reason and not just the delta.
5. What was asked about but did not change, which captures the concessions that were declined.

Anthropic's `revisions.md` reference for the skill lays these out as a table.